# Memo to organization owners: what "allow" does to a plugin's scan result

**To:** organization owners, and members whose custom role can manage **Libraries**
**About:** allowing plugin versions in claude.ai (Claude Enterprise)

Both groups above can allow a plugin version whose content scan failed. Content scanning is an organization setting that checks newly stored versions, and the Plugins API reports the outcome in each version's `content_scan`. Our tooling reads that field, so please note three effects.

**1. Allowing a failure can change what the API shows.** The API can report the scan as `completed` with the assessment `warn`, carrying the failed scan's `reason`. For as long as it does, the version is treated as any `warn` version: members can be served it, and a request can make it the served version.

The response carries no marker for this. A script that sees `warn` cannot know whether the scan raised a warning or whether one of you allowed a failure, so tell the release team when you allow one.

**2. Allowing a `warn` changes nothing visible.** If the scan already reads `warn`, its `content_scan` stays exactly as it was after you allow the version.

**3. When a version stops being allowed, members can lose the plugin.** The API goes back to reporting the verdict of the version's newest completed scan.

| Verdict reported afterward | If this version is the served one |
| --- | --- |
| `pass` or `warn` | The scan does not withhold it |
| `fail` or `unknown` | It is withheld from members |

A withheld plugin is not replaced by an earlier version. Before an allowance ends on a served version, ask the release team to serve a version whose scan permits it.